**Q: Is scoring strictly against the job post supposed to get me better candidates too, and not only keep me out of legal trouble?**

Yes, that is the second argument made by the fair-screening reference in the hiring-screener skill, part of Anthropic's small-business plugin. Alongside the legal reason, it claims that rubric-only scoring, meaning scoring only on the skills, experience and requirements in the job post, produces a better shortlist. In its words, "The strongest field hire in a trade often has the worst resume in the stack." Its logic is that each point of score given to presentation is a point taken away from the question of whether the person can do the job.